A consultant named Graham is guiding a client's port into a language whose type checking runs cheaply. He wonders whether compiling really needs to be a separate phase after all the files are converted.

It may not. Before translation is kicked off, the `code-migration` skill in Anthropic's Claude Code Migration Kit tells Claude to check the "referee price": whether the target language's typecheck is cheap. If it is, Step 4 (compile) dissolves into Step 3 (translate everything).

Making that happen takes a change the skill calls the dissolve edit, which removes the relevant denies from settings.json. The skill treats this edit as the human's act at the gate. Claude asks Graham to remove those denies and never edits the file itself. Once Step 4 has dissolved, `prompts/05-survey-build.md` is skipped entirely.